**Q: A colleague told me the client-report skill in anthropics/financial-services includes a chart of the allocation, and also lists holdings security by security. Did she get that right?**

She did. In Anthropic's client-report skill, from the meeting-prep-agent plugin, the allocation overview shows the current allocation with a visual, either a pie chart or a bar chart. Alongside it is a table with four columns: asset class, % of portfolio, $ value and benchmark %.

The holdings detail step follows with a table of individual positions. Its seven columns are security, asset class, shares, price, value, % of portfolio and QTD return, where QTD means quarter to date.